Adding a strict tool or an output format to a Claude API request narrows the points at which its turn can pause. Choosing a model that is unable to continue an incomplete block has the same effect, and so does `stop_sequences` in some requests. In each of these cases, the one place a pause can fall is immediately following a server tool call or result. The restriction is part of the Resumable Messages beta.